When an answer would run to a paragraph, it should be divided across several cards, because a card's back is supposed to hold a rule. A card's front should ask something instead of naming a topic. Each card should carry just one concept, which turns the elements of negligence into four cards. And a citation to the card's source lets the student verify it while drilling. These four rules govern card writing in the law-student flashcards skill from the anthropics/claude-for-legal repository.